**`AddOAuth2Introspection` in a C# MCP server**

`AddOAuth2Introspection` comes from the `Duende.AspNetCore.Authentication.OAuth2Introspection` package and lets a C# Model Context Protocol (MCP) server validate opaque tokens through token introspection. It is the fallback choice: use it when the authorization server supports introspection but has no ASP.NET Core library of its own. If such a library exists, use that in place of `AddJwtBearer`. The Duende handler doesn't validate the token's audience, so check `aud` yourself in the `OnTokenValidated` event.